**How long can a single call run under Managed Agents async tools?**

*We're moving long jobs to async tools in Claude Managed Agents (beta), and I figured "async" meant per-call timeouts go away. True?*

They remain. Calls made from the agent's scripts have these limits:

- **`bash`:** roughly 5 minutes.
- **MCP tools:** roughly 4 minutes, or roughly 5 when the MCP server keeps streaming its response. A call that becomes an MCP Task gets a different time limit.
- **Other tools run by `EnvironmentWorker` or the session tool runner:** 325 seconds in the latest SDK version.

A custom tool call is the case without a timer of its own, provided that your code answers it directly and uses neither `EnvironmentWorker` nor the session tool runner.